An application that gives Claude tools through the Claude API needs to recognize the moment when Claude asks for one of them to be run. The response signals it with `stop_reason: "tool_use"`, and the expected reaction is to execute the tool and carry on. Agentic flows have a second unfinished state, in which the model has paused and is resumable. The Claude API labels that one `stop_reason: "pause_turn"`.